A yoga instructor's scheduling app creates her online classes weeks ahead and saves the link she uses to open each one as host. Her developer wonders whether that saved link will still work on the day, and whether it could also go to students.

The link in question is `start_url`. The Zoom plugin, a partner-built Claude plugin in Anthropic's knowledge-work-plugins repository, explains in its REST API skill that creating a meeting through the Zoom REST API typically returns a `start_url` meant for the host. The skill describes it as "often time-limited, and tied to the host context".

Two things follow for the developer. Because the link is often time-limited, he should not assume that a copy saved weeks earlier stays valid. Because it belongs to the host, students should receive `join_url` instead, which is the link for participants.